**`daytona_webhook.py`**

`daytona_webhook.py` is the FastAPI app in the Daytona demo of anthropics/claude-quickstarts. It receives Anthropic's `session.status_run_started` webhook and verifies it with `client.beta.webhooks.unwrap()`. It then drains the work queue of the self-hosted environment, where managed-agent sessions wait to be claimed:

```python
client.beta.environments.work.poller(drain=True, auto_stop=False)
```

For every session it claims, the app creates a Daytona sandbox, uploads `sandbox_runner.py` to it and starts that runner.